The on-call guide for a vending-machine restocking app needs a short timeline: what happens between the app handing a task to its agent and a script running on the depot's server?

With Claude Managed Agents self-hosted sandboxes (beta), a `self_hosted` environment behaves as a work queue, served by an environment worker, a process on your own infrastructure. A session passes through three stages:

1. The app creates a session that targets the environment, and Anthropic enqueues it as a work item.
2. The worker claims that item, then downloads the agent's skills and the session's memory stores.
3. Claude, running on Anthropic's side, requests tool calls. The worker executes each one locally and posts the result back to Anthropic.

When no worker is connected, the session remains queued at the first stage rather than failing.